Owen, an engineering manager, keeps a sticky note that says "run the checks after Claude edits anything." People forget it, and he wants the step to happen without anyone remembering.

A hook in a Claude Code plugin fits this need. A hook runs something automatically at a point in Claude Code's lifecycle, such as after every file edit. What it runs can be any of five things:

- a shell command
- an HTTP request
- an MCP tool call
- a prompt to a model
- a subagent

A plugin's hooks are saved in `hooks/hooks.json` at the plugin root. Owen's team can add an entry under `PostToolUse` with the matcher `Write|Edit` and a hook of type `command`, which runs a shell command after Claude writes or edits a file. Once the file is saved, `/reload-plugins` or a new session loads it.